Marta runs operations at a small property insurer. Her team sorts incoming messages into categories by hand, and the rules for which message goes where are tangled and full of exceptions. She has only a modest pile of past messages that someone has already labeled, so she doubts she has enough examples to teach a system the job.

Her problem is a classification task, meaning the assignment of items to categories. Anthropic's claude-cookbooks repository on GitHub has a guide for it called "Classification with Claude", kept in `capabilities/classification/`. It teaches how to use Claude for classification, especially in scenarios with complex business rules and limited training data, which are the two conditions Marta faces.

To begin, she opens `guide.ipynb` in that folder. The guide covers data preparation, prompt engineering with retrieval-augmented generation (RAG), testing and evaluation.